Diego, a computational biologist, cleans up each new dataset by chatting with an AI one instruction at a time. It is faster than working alone, yet nothing moves the moment he leaves for a seminar.

The Claude Academy course AI Fluency for Scientists (beta) describes this limit: in a chat you direct every step, so the AI saves you time only while you are there. Working agentically means handing over a whole workflow instead. The part of the course called "Learn to work agentically" shows how to make that handover and how to know whether the result can be trusted. Diego would finish it with two things: a tested skill that does part of his work the way he would, and an agent that reports on his field every week.